Editing the system prompt of a session that has already been created is not possible in the Claude Managed Agents beta; `sessions.update()` cannot change the configured `system` field. Adding to the system-level context remains an option. If, for example, a data-analysis agent should learn between two turns that a column was renamed, the developer can append that note to the session. The mechanism is an event sent between turns, and its type is `system.message`.